Limited networking with package managers and MCP servers allowed is a combination that a Claude Managed Agents cloud environment can express in three keys. The mode is `"type": "limited"`, and two booleans accompany it: `allow_package_managers` and `allow_mcp_servers`. In Python they are written as `{"type": "limited", "allow_package_managers": True, "allow_mcp_servers": True}`. That dictionary is the value of `networking`, inside the `config` given to `client.beta.environments.create`.